Microsoft's Frontier Program was the channel through which Claude in the Researcher agent, Microsoft's reasoning agent, began rolling out on September 24, 2025. The rollout went to Microsoft 365 Copilot licensed customers who opted in. The same program also let users opt in to try Claude in Copilot Studio in order to build agents.